`enforcement_status[]=restricted` and `enforcement_status[]=banned` are the filters that narrow a Claude Platform user profile list to profiles with an open enforcement action, meaning a restriction or ban from Anthropic. Send both to find every such profile. Keep requesting pages until `next_page` is `null`, since a page can hold zero profiles, or fewer than `limit`, before the list is finished. When only one profile matters, retrieve it with `GET /v1/user_profiles/{id}` instead.